**Coded labels, legends and blank boxes on a floor plan**

Some floor plans mark a machine only as `M-04` and explain the code in a key. In that case the key gets read first and supplies the name used to propose an asset, the proposal credits the key, and `M-04` stays exactly as drawn. Unlabeled boxes are tallied and raised as a question instead of being treated as machines, while doors, walls, columns, utilities, dimension lines, notes and aisle names are skipped. These are the drawing-reading rules of the Claude for Manufacturing `daily-production-report` skill, under which a machine is a labelled shape.